**Q: Am I right that the Common Room account plan command can still label stakeholders if we don't have Spark?**

A: Yes, provided there is activity data to work from. The Common Room plugin's `generate-account-plan` command gives Claude a three-level fallback for sorting contacts into roles such as Champion or Economic Buyer. The first choice is persona data from Spark, one of the research sources the plugin draws on, whenever it is available. If Spark is unavailable, Claude is told to infer the role from the contact's engagement patterns and how recent their activity is. When no activity data exists either, the instruction is to classify the contact as Unknown.